**Q: Claude Code sessions on our own compute: what can we customize?**

In a self-hosted environment, where Claude Code cloud sessions execute on infrastructure your organization operates, there are five ways to customize sessions:

- Wrapper scripts, which supply per-session credentials
- Lifecycle hooks
- On-demand runners (a runner is the program on your hosts that executes sessions)
- MCP servers
- Permissions

The control plane stays outside your infrastructure. Session orchestration, queueing, and the claude.ai interface continue to run on Anthropic's side, while session execution moves into your network. Self-hosted environments are in public beta on Team and Enterprise plans, and they are off by default.